`CMA_SANDBOX_WORKSPACE_KEEP` shortens how long a session's `/workspace` stays on a Docker Compose deployment of self-hosted Claude Managed Agents upgraded from 0.16.0 or earlier. A workspace usually stays for 7 idle days, so leave disk space for each one. To keep it for less time, set the variable in `.env`:

```
CMA_SANDBOX_WORKSPACE_KEEP=3d
```